**How many of a part does an assembly need?**

A parts coordinator is preparing a kit for a technician's rebuild job. She needs to know which components make up a particular assembly and the quantity of each, and she wants to check recent tickets on that equipment first.

If her company keeps its service data in Motherboard, the platform for field service teams that maintain complex equipment and robotic fleets, she can ask Claude through the Motherboard connector. With it, Claude can look up and search service tickets, equipment, parts and assemblies. It can also follow relationships between records, such as which parts go into an assembly and how many. The coordinator can ask for the assembly's parts with their counts, then ask Claude to search the service tickets for the same equipment, all in one conversation.